**Giving a whole organization the same Claude Code variables and permissions**

When everyone in an organization needs Claude Code to start with custom environment variables, the method is to launch it through a wrapper script that sets them beforehand. Deciding what Claude Code is and isn't permitted to do is a separate job, expressed as allow/deny lists. Test those lists carefully, because a `*` wildcard may not match the way you assume. The lists belong in `.claude/settings.json` files.